# Annotated session log: a travel assistant with a message queue

This log follows an application on the Claude Messages API that combines an async `check_visa_rules` tool, a server tool, and programmatic tool calling. A late result is a result for an earlier async call, sent in a later message. The visa call is running throughout.

**Response 1** ends with `pause_turn`. It contains a `server_tool_use` block whose `id` appears in no later block's `tool_use_id`, so the server call is unfinished and the API runs it on the next request. The visa result comes in at this moment. The application resends the paused response with nothing after it and queues the late result. Attaching it would be accepted, yet Claude might mistake it for part of the server tool's output, tell the user, and wait.

**The user types** "Make it four nights." The text is queued too.

**Response 2** isn't paused. It has a `tool_use` block whose `caller` field names code execution, which marks a call made by Claude's code. Such a call can't be async, so the application answers with a final result and puts the late visa result in the same `user` message. The queued text stays out: while a run of Claude's code, a server tool call, or an MCP connector call is unfinished, only `tool_result` blocks are allowed there.

**Response 3** stops at `max_tokens` with another unfinished `server_tool_use` block. The stop reason is neither `pause_turn` nor `tool_use`, so the application drops this response from `messages`.

**Response 4** leaves no server call, connector call, or code run unfinished. The application now sends "Make it four nights."